A finance engineer is about to load 150 wallets into Tres Finance and knows some were added last quarter by a colleague. He asks how Claude can tell which ones are already there.

For batches of up to 200 wallets, the tres-wallets-upload skill in the TRES Finance plugin for Claude Code has Claude query Tres with the batch's addresses:

```graphql
{
  internalAccount(identifier_In: ["addr1", "addr2", ...]) {
    results { id name identifier parentPlatform }
  }
}
```

Claude then builds a lookup from the address (`identifier`) in lowercase and the network (`parentPlatform`) in uppercase:

```
key = identifier.toLowerCase() + "|" + parentPlatform.toUpperCase()
```

A row whose key matches a result is treated as existing. The engineer's 150 wallets fall within the limit. For a batch of more than 200, the skill skips this API check and shows a note in the preview instead.